**How much integration time does the Model Hardware Standard save?**

According to Anthropic, the Model Hardware Standard (MHS) cuts integration work that usually takes weeks or months down to hours or minutes. That figure is Anthropic's own claim, made in the Claude changelog entry of Aug 27, 2026 that announced MHS as a research preview with access by application. MHS is a shared specification for AI agents to safely operate lab and manufacturing devices such as microscopes, liquid handlers and robotic arms. Anthropic also noted that Claude's spatial and physical reasoning has limits that still require expert oversight.